**Import date versus relationship start (Small Business plugin)**

"The date a record was imported is not the date the relationship started," warns `crm-of-record.md` in Anthropic's Small Business plugin. A bulk import can stamp a whole set of open leads with one timestamp, matching to the second, and any lead age calculated from it means nothing. For that reason a skill looks for suspiciously identical timestamps before it scores on age. The trap appears in Shopify's `createdAt` and HubSpot's `createdate`, and in Zoho CRM it shows up in `Created_Time`.